An accounts payable accrual, as the `journal-entry-prep` skill in Anthropic's finance plugin defines it, records goods or services that were received but not yet invoiced at period end. The skill's typical entry has two lines. The debit goes to an expense account, or the cost is capitalized if it is asset-qualifying. The credit goes to accrued liabilities. The skill is published in the anthropics/knowledge-work-plugins repository on GitHub.